An automatic retry loop will keep failing on a Claude API conversation whose thinking block was rejected as "bound to a different conversation," because identical history gets the identical 400. A bug fix in the editing code leaves the conversation stuck too while the edit remains in its messages. The request itself has to change. Either remove the named block plus all later `thinking` and `redacted_thinking` blocks, or send the `thinking-binding-controls-2026-08-01` beta header and set `thinking.block_binding.prefix_mismatch_behavior` to `"drop_block"`.